Connectors aren't imported into Claude Desktop on 3P (Claude Desktop on a third-party provider) when an organization moves from Claude Enterprise. They belong to the new configuration, where admins set them up as managed MCP servers. Custom roles and model access settings need rebuilding too: admins set them up again at the provider and in the new configuration.